Invoices for a podcast show-notes agent keep coming in higher than the developer's spreadsheet predicts. The spreadsheet assumes that the request's output limit covers every token generated, including the planning notes that a stronger model writes partway through.

That assumption is wrong for the advisor tool (type `advisor_20260301`, in beta on the Claude API with the header `advisor-tool-2026-03-01`). The tool lets a faster executor model consult a more capable advisor model mid-generation. The top-level `max_tokens` does not bound what the advisor writes, and that output is the largest driver of the advisor's cost.

Control it separately. In the Messages API, put a `max_tokens` field on the advisor tool definition for a hard per-call cap, or add a user-message line that asks the advisor for brevity as a soft limit. Managed Agents configures the advisor in the agent's `multiagent` block and offers no `max_tokens` option.